"Everything from this workspace lands in our own bucket," reads a draft of the internal architecture notes at a news-summarization service. The engineer checking it wants to know whether that sentence is accurate.

It has two exceptions in a Claude Platform workspace with Enterprise Frontier Safeguards (EFS) on. The first concerns batches: Anthropic stores their prompts and responses outside the company's bucket. If the organization has Legacy Zero Data Retention (ZDR), the workspace refuses new batches instead. The second is temporary: until the bucket change takes effect, Sealed Safety Data might go to Anthropic-managed storage.

The engineer rewrites the notes to list both exceptions. For the second, the fix is procedural: confirm that the bucket change took effect before sending real traffic. For the first, the team finds out whether its organization has Legacy ZDR, because that decides between outside storage and refusal.